**Q: Caching is switched on, the big document in my Claude prompt never changes, and yet `cache_read_input_tokens` stays at zero. The only thing that varies is a request UUID on the first line. Surely that can't matter?**

It matters a great deal. Prompt caching in the Claude API is a prefix match: requests are compared from the start, and a change of even one byte anywhere in the prefix invalidates everything after it. Your UUID comes first, so the unchanged document behind it is invalidated on every call. Other silent invalidators of this kind include `datetime.now()` in the system prompt, unsorted `json.dumps()` output, and a tool set that varies. Take the UUID out of the system prompt, repeat the request, and check `response.usage.cache_read_input_tokens` in the Python SDK, which counts tokens served from cache.